**Q: I have a working custom tool in Claude Managed Agents. I figure I must add some async flag to its definition to run it in the background. Which field is it?**

There isn't one. Async tools, which let your client run a slow tool in the background while messaging the agent, require no change to the tool's definition. You turn them on when you create the session for the agent. The tool keeps the usual four fields: `"type": "custom"`, `name`, `description` and `input_schema`. This Python definition works as is:

```python
{
    "type": "custom",
    "name": "deploy",
    "description": "Deploy a Git branch to staging",
    "input_schema": {
        "type": "object",
        "properties": {
            "branch": {"type": "string", "description": "Branch name"},
        },
        "required": ["branch"],
    },
}
```

Managed Agents is in beta, under the header `managed-agents-2026-04-01`.